**Reviewing Claude's analysis plan before execution**

The plan review is the stage at which a user reads Claude's proposed approach to a financial analysis before any of it is run. It allows four actions: checking the data sources Claude intends to use, verifying that key assumptions are reasonable, identifying missing components, and adjusting the approach. This preliminary review often catches issues that would be costly to fix once the analysis is complete.